**Q: I assumed chaining meant firing off all my Claude subtasks at the same time and collecting the answers. Is that right?**

No. In a chaining workflow with Claude, the steps run one after another. Chaining splits a large task into smaller subtasks that are non-parallelizable, meaning they can't run simultaneously because they build on each other.

A video pipeline shows the dependency. Claude first selects the most interesting topic, then researches that topic, then writes a script for a short video. The research step needs the chosen topic, and the script step follows the research. When the parts of your task depend on earlier results like this, a chain of sequential requests is the pattern that fits.